**Will developers see our gateway's custom rates in Claude Code, or only admins? Some of mine still show list price in `/usage`.**

Developers can see them. With Claude Code v2.1.268 or later on the server, the Claude apps gateway puts the rates from its `pricing` block into the `managed` policies it serves, as the `modelPricing` managed setting. Developers matched by a policy then see those rates in `/usage`, the status line, and OpenTelemetry.

For those still at list price, check two things. A developer who matches no policy receives no managed settings, so their figures stay at list price. The client version also matters: Claude Code applies the setting in v2.1.242 or later, and showing a markup takes v2.1.271 or later.